**Q: I keep extended thinking switched off in my Claude Code settings, but occasionally I'd like it back for a single tricky session without touching the file. Any trick for that?**

Use the `MAX_THINKING_TOKENS` environment variable, which takes precedence over the `alwaysThinkingEnabled` setting for one session. A positive value turns thinking on even when the key is `false`. On adaptive-reasoning models the number itself is ignored, so a larger value makes no difference there.

It works in the other direction too: `0` turns thinking off for the session, under the same limits as `false`. That means it has no effect on models that always think, such as Opus 5.5, Sonnet 5.5, Haiku 5.5 and the Fable models, and on third-party providers Claude Code only omits the `thinking` parameter, so adaptive-reasoning models may still think.